# Postmortem exercise: the dashboard that showed a closed Safety Case as open

The scenario below is hypothetical. It involves the Safety Cases API, which is in beta and belongs to Anthropic's Compliance API. A Safety Case is something Anthropic sends an organization to investigate and respond to within 7 calendar days.

**What happened.** A team's job read a new Safety Case, stored it as open, and never saw it again. Nobody responded. Later an engineer fetched it directly and found `status.type` set to `closed` and `status.reason.type` set to `window_ended`. That reason means Anthropic got no valid response within 7 calendar days of `created_at`. The other two close reasons are `responded`, meaning Anthropic has your response, and `ended_by_anthropic`, meaning Anthropic ended the Safety Case before the window ran out.

**Cause 1: the wrong filter.** The job filtered on `created_at`. Such a filter misses a Safety Case that closes or gets a Safety Notice (a message from Anthropic) after the first read, and it can even miss a new Safety Case. The dashboard never learned of the closure.

**Cause 2: waiting for a reminder.** The team assumed a Safety Notice would arrive before time ran out. A Safety Notice can't be relied on for that. A Safety Case with no file in the organization's Case bucket gets no automatic reminder.

**Fixes.**

1. Filter on `updated_at`. Run once without `updated_at[gte]`, store the largest `updated_at` read, and send it as `updated_at[gte]` each time afterward. The response then includes Safety Cases that opened, closed, or got a Safety Notice since that time.
2. Run the job regularly so that new Safety Cases surface promptly.
3. Track the 7-day window internally from each `created_at`.